`client.Beta.Messages.Batches` is the service in the Claude Go SDK for Message Batches that need a beta feature. A Message Batch is a collection of Messages API requests processed asynchronously. This service takes the place of `client.Messages.Batches` for such batches, and it works with the `Beta` twin of every batch type. For instance, `MessageBatchNewParams` becomes `BetaMessageBatchNewParams`, and `MessageBatchGetParams` becomes `BetaMessageBatchGetParams`.

```go
// Without beta features: client.Messages.Batches
// With a beta feature:   client.Beta.Messages.Batches
params := anthropic.BetaMessageBatchGetParams{}
```